**A virtual environment first, then the SDK (macOS and Linux)**

On a Mac or a Linux machine, a pip user should have an active virtual environment before installing the agent library. `python3 -m venv .venv` makes the environment and `source .venv/bin/activate` switches it on. With that done, pip can fetch `claude-agent-sdk`, the Python package of the Claude Agent SDK, Anthropic's kit for building autonomous AI agents:

```bash
python3 -m venv .venv
source .venv/bin/activate
pip install claude-agent-sdk
```